Anthropic's Small Business plugin has a contract-review skill that tells Claude to reserve red flags, its strongest warning label, for genuinely non-standard terms. When a clause is boilerplate (standard wording) and also fair, Claude is told to leave it out. The skill's gotchas file gives the reason: over-flagging trains the user to ignore the summary. In its words, "If everything is a red flag, nothing is."